A logistics company's engineer is configuring a proxy so that Claude can reach a shipment-tracking MCP server inside the warehouse network. She created an MCP tunnel last week, but now she can't remember which hostname her routes should sit under.

MCP tunnels on Claude Platform, a research preview feature, route traffic to MCP servers running in a private network. Each tunnel has a detail page in the Claude Console, and opening the tunnel shows two sections: **Connection** and **Certificates**. The Connection section holds the **Domain** and the **Token**.

She copies the Domain value, which was assigned automatically and has the form `abcd1234.tunnel.anthropic.com`. Her proxy's routes are subdomains of that domain. If she names the tracking route `shipments`, its host becomes `shipments.abcd1234.tunnel.anthropic.com`. The Certificates section on the same page is where the tunnel's CA certificates are added and listed.